**Turning triaged security findings into structured data**

Issue trackers, dashboards and SIEMs consume structured data, while a triage agent hands back a table and commentary. The vulnerability detection agent published in the Claude Cookbook on April 22, 2026 bridges that gap with one more Claude Agent SDK call in Python. A final, toolless `query()` receives the triaged text together with an explicit schema and is asked to return JSON that matches it. This closing call, which follows the threat model, find and triage stages, is the pipeline's report step.